**Copying a built-in tool config to an MCP tool**

A per-tool configuration written for the built-in agent toolset cannot be reused unchanged for a Model Context Protocol (MCP) tool. The `type` field has to be dropped, and any web settings meant for `web_search` or `web_fetch` have no application to MCP tools. What remains acceptable is `name`, `enabled`, and `permission_policy`, the only fields allowed in the `configs` entries of an `mcp_toolset` in Claude Managed Agents (beta). Below, `type` appears on the toolset itself and not on the tool entry:

```json
{
  "type": "mcp_toolset",
  "mcp_server_name": "github",
  "configs": [{ "name": "delete_repository", "enabled": false }]
}
```